**Chunking and prompt caching for PDFs**

Chunking means splitting a large PDF into smaller parts, and it is a best practice for PDF support in the Claude API when a document calls for it. Dense files can fill the context window before they reach the page limit, and large ones can fail early even through the Files API. Prompt caching addresses a different need: enable it when the same PDF is analyzed repeatedly. Both practices are recommended for optimal results.